**MCP transport methods and how to choose one**

A transport method in the Model Context Protocol (MCP), such as STDIO or StreamableHTTP, carries messages between clients and servers. The choice should rest on three criteria: deployment requirements, functionality needs, and scaling constraints. STDIO, for example, is used for local development, while StreamableHTTP can involve sacrificing features for scalability.